# Worked example: updating a custom skill for Claude, then checking the workspace

This example uses the Anthropic Python SDK, where the Skills API is GA in SDK 2.x and `client.skills` needs no beta header. It also uses helpers defined in the Claude Cookbook notebook "Building Custom Skills for Claude" (published October 15, 2025).

A developer has added healthcare benchmarks to a custom skill named "Financial Ratio Analyzer". The edit is committed to Git so that the change is tracked, and the scripts are checked to see that edge cases are handled gracefully. Next comes a new version:

```python
from anthropic.lib import files_from_dir

version = client.skills.versions.create(skill_id=skill_id, files=files_from_dir(skill_path))
```

A skill is always tested before production deployment, so the developer runs a healthcare company's figures through it. To see what the workspace now holds, the notebook's `list_custom_skills` helper supplies four fields per skill:

```python
for skill in list_custom_skills(client):
    print(skill["display_name"])
    print(skill["skill_id"])
    print(skill["latest_version_id"])
    print(skill["created_at"])
```

The notebook's `review_and_cleanup_skills` function prints an inventory from those same fields. Its `dry_run` argument defaults to `True`, which makes it safe to call just for the report:

```python
cleanup_summary = review_and_cleanup_skills(client)
print(cleanup_summary["notebook_skill_ids"])
```

That call lists what would be deleted and deletes nothing. Since the analyzer is heading to production, the developer stops here. Passing `dry_run=False` would run the notebook's `delete_skill(client, skill["skill_id"])` helper on each of the notebook's skills, this one included, and remove them permanently.